**Questions and answers: getting Claude progress updates working across platforms**

*Why does `display: "updates"` return a 400?*
The beta is probably missing. Progress updates are short notes before tool calls, and the thinking value `"updates"` needs `thinking-display-updates-2026-08-18`. Without it, the API answers with the `invalid_request_error` it gives for any unrecognized value. With it, each `thinking` block that has text is an update.

*Where can I use the beta?*
It is available on Microsoft Foundry, Claude Platform on AWS, Amazon Bedrock, Claude Models on Google Cloud (Google managed or Anthropic managed) and the Claude API. For bedrock-runtime, include this in the request body:

```json
{ "anthropic_beta": ["thinking-display-updates-2026-08-18"] }
```

The feature is ZDR (zero data retention) eligible, with restrictions on Covered Models.

*My model's notes arrive as `text` blocks. Why?*
Check the model ID. Updates are `thinking` blocks on `claude-sonnet-5-5`, `claude-sonnet-5-6`, `claude-opus-5-5`, `claude-opus-5-6`, `claude-fable-5`, `claude-fable-5-1`, `claude-fable-5-2`, `claude-mythos-5-1` and `claude-mythos-5-2`. Models outside that list write the notes as `text`.

*The stream goes quiet before an update. Is it stuck?*
A wait of several seconds is normal. The update then arrives as `thinking_delta` events and a `signature_delta`, ahead of the tool call's block. Under `"updates"`, count the block as an update as soon as a delta contains text.

*Can an update show the user a code snippet?*
Its text is a summary, so use another route. Give the model a tool that messages the user, and let exact text travel through it.